**What would let me notice if an Access Transparency event I verified in March is served differently in June?**

A record you kept yourself. With the Access Transparency transparency log (beta), save a record of every event you verify, alongside the checkpoint. Any time you read that event from the Activity Feed again, it has to come back with the same index (its position in the log) and produce the same leaf bytes as when you verified it. An event that had an index is never allowed to lose it.

Coverage depends on what you re-read. If your June run pages through recent events only, it re-checks only those, and the March event is untouched. To re-check older events, run verification again on the copies you kept.